A site reliability engineer at an online retailer keeps delaying a patch because the last one took checkout down for an afternoon. Anthropic's Michael Moore describes this pattern in "Seven security projects for defenders to start now" (December 18, 2026): teams hesitate to patch because they fear an outage. His remedy is to make a bad patch cheap to catch and undo by investing in automated tests, canary deployments, and fast rollback. A team that can roll back or rebuild quickly can confidently let agents ship more patches, which is why Moore calls the post's resilience work vital here. Once the engineer does ship the patch, one step remains. Moore says the fix must be verified on the running system: "A closed ticket is not evidence that the vulnerability is gone."